Three stages follow a request for a change in most agentic coding sessions: context is gathered, action is taken, and the results are verified. When more is needed, Claude returns to the first stage for additional context. This cycle is called the agentic loop, and Delba de Oliveira set it out for Claude Code users in an article on verification loops and skills dated July 22, 2026.